`thinking: {"type": "disabled"}` is the setting that turns thinking off on Claude Haiku 5.5 in the Messages API. Without it, adaptive thinking is on, and that includes requests that contain no `thinking` field at all. Leaving the field out of code migrated from Claude Haiku 4.5 therefore does not produce a request without thinking.

```json
{
  "model": "claude-haiku-5-5",
  "max_tokens": 16000,
  "thinking": { "type": "disabled" },
  "messages": [{ "role": "user", "content": "..." }]
}
```